**Q: I noticed something on one of my Shopify product pages that I think is hurting sales. Am I right that the Shopify Sales & CRO Skills - Automations.app plugin can turn a hunch like that into a proper test?**

You are right, provided the starting point is a concrete observation from a Shopify storefront URL that you supply. The `shopify-cro-experiments` skill in this Claude marketplace plugin takes that observation and turns it into a measurable conversion rate optimization experiment, that is, a test whose effect on how many visitors convert can be measured. Product pages are among the areas it is meant for. Others include collections, offers, signup and cart recovery, so an observation about a collection page or a signup prompt can go through the same skill.